A curriculum coordinator reviewing chat transcripts for her district notices that the output folder holds web-page versions of each handout, yet the messages to teachers never mention them. She asks whether something was forgotten.

Nothing was forgotten. The `k12-lesson-plan-creation` skill in the anthropics/k12-teacher-skills repository has a Word path, on which every document is an editable Word file. Its render command also writes `.html` files next to the `.docx` files, but those are working files. The skill instructs Claude never to link or name them. It also limits how Claude describes formats in its prose on this path: the only format word it uses is "Word document". A teacher on the Word path is therefore told about a Word document for the lesson plan or the student materials, with no reference to the `.html` copies.